A ticketing company keeps files named `prompt_v7_final.txt` and `prompt_v7_final2.txt` for its refund assistant. Reverting to an older wording means swapping files and shipping a release, which nobody wants to do during a concert on-sale.

Claude Managed Agents (beta) keeps that history on the server. The agent is persisted there, and any update that changes it yields a new version. Each session can be pinned to one version when it is created, as in this Python call, where `environment` is an environment created earlier:

```python
session = client.beta.sessions.create(
    agent={"type": "agent", "id": agent.id, "version": agent.version},
    environment_id=environment.id,
)
```

Promoting new instructions means pinning sessions to the newer version, and rolling back means pinning them to an earlier one. Neither step requires a deploy. If the company runs on Amazon Bedrock, it should read Claude Managed Agents for Amazon Bedrock first, since some details differ.